A proxy that is still serving a certificate proves nothing about whether setup passed while you replace the setup-created certificate authority (CA) of a Claude Enterprise MCP tunnel. After a failed run it carries on with its existing certificate until that expires, and the daily renewal raises the issue only in the last 30 days. Fix the failure and run setup again first. Then confirm that the stored CA signed the stored server certificate, on Docker Compose with `sudo openssl verify -no-CApath -no-CAstore -CAfile data/ca.crt data/tls.crt`. Anything but `OK` means you stop and leave every certificate unrevoked.